**Q: The permission set is done. I can't find anything called "AWS sign-in" under Credential kind in Claude Desktop, though. What do I choose?**

The option is labeled **Interactive sign-in**. In Claude Desktop on 3P, open **Developer > Configure Third-Party Inference…** and go to the **Connection** section. Set **Inference provider** to **Claude Platform on AWS** and **Credential kind** to **Interactive sign-in**, then fill in the connection fields. Add at least one model under **Models**, since with AWS sign-in you list the models yourself. Click **Test connection** and sign in when your browser opens. Finish with **Apply Changes** and **Save & Restart**. Should the app ask you to sign in a second time, click **Sign in with AWS**.